**Which ActionsManager method fits the job?**

This guide is for developers working with the TypeScript `ActionsManager` class in the email-agent demo of anthropics/claude-agent-sdk-demos (Actions Specification v2). Templates are action definitions stored as files, and instances are agent-created actions with parameters filled in.

**To read templates from disk,** call `loadAllTemplates()`. It empties the template map first, loads each file in the actions directory that passes the check below, and resolves to an array of configs.

```typescript
file.endsWith(".ts") && !file.startsWith("_")
```

**To list what is already loaded,** call `getAllTemplates()`, or `getTemplate(id)` for a single config. These read from memory, and `getTemplate(id)` returns `undefined` for an unknown ID.

**To switch a template off without deleting it,** rename the file with a leading underscore and reload. The same prefix suits any `.ts` file in that directory that isn't meant to be a template.

**To make an agent-created action executable,** pass it to `registerInstance(instance)`, which stores it by `instanceId`. Use `getInstance(instanceId)` to check whether it is still stored.

**To drop old instances,** call `pruneInstances()`. It is optional, and its `maxAge` defaults to `3600000` milliseconds (one hour), measured from `createdAt`. Choose the value with care, since a removed instance can't be executed and returns `Action instance not found`.

**To see a template's run history,** don't rely on `getTemplateLogs(templateId, limit = 50)`. It is a placeholder that returns an empty array. Read the JSONL log files in `agent/custom_scripts/.logs/actions` and filter the entries by `templateId` yourself, or implement the method that way, along the lines of `ListenersManager.getListenerLogs()`.